**Q: How often should organizations be reviewing their security now? Any view from Booz Allen?**

Continuously, according to Brad Medairy, President of National Cybersecurity at Booz Allen. In an Anthropic article dated October 6, 2026 about Project Glasswing, Anthropic's limited access program for defenders of critical infrastructure, he said: "Our research shows that frontier models have the ability to autonomously execute the full cyber kill chain." The claim rests on Booz Allen's own research and concerns frontier models generally, not one named model. Medairy concluded: "Organizations must operate continuous cyber security reviews and defenses to keep pace."